**Q: Which file does the Anthropic SDK open when I use profiles, and what if nothing is there?**

That depends on how the profile is chosen. A profile is a named configuration file, and profiles appear twice in the SDK's five-step credential order.

In third place is the profile you name in `ANTHROPIC_PROFILE`. The SDK loads `<config_dir>/configs/<name>.json`, so `ANTHROPIC_PROFILE=staging-profile` maps to `configs/staging-profile.json`. When that profile is missing, the SDK reports an error. It does not continue to the Workload Identity Federation variables in fourth place, even if they are fully set.

In fifth and last place is the active profile. Its name comes from `<config_dir>/active_config`, and the fallback is a profile called `default`.